During a product launch week, a hardware startup's engineers worked with Claude far more heavily than usual. The finance lead later found that the bill was higher than the seat count could explain, although nobody had been added or upgraded.

One thing to check on a Claude Team plan is whether usage credits are enabled. Each seat comes with usage limits, and usage credits cover use beyond those limits. When they are enabled, the bill may include charges for that extra usage in addition to the seat charges. The condition matters, since these charges are tied to usage credits being turned on for the plan. Usage credits are also distinct from the monthly Claude API credits that Team plans include, because usage of those API credits is never charged to the Claude plan.